Lena, a quantitative researcher, wants each analyst agent to read earlier notes and save new ones. She searches for a "save" or "recall" call for the agent to make and finds none.

The research-desk workshop for Claude Managed Agents, in Anthropic's cwc-workshops repository, explains why: memory isn't a separate API the agent calls; it's "a filesystem the session is born with." The work happens at session creation.

In Act 3, the stub TODO(workshop-5) in `src/lib/analysis.ts` attaches the desk memory when an analyst session is created. Lena adds a resource with three elements:

- the type `memory_store`
- `read_write` access
- mount instructions

With that in place, the analyst session starts with the shared store mounted, and the note it writes about a company shows up in the app's Memory tab after the run.